`commands/dcf.md`, in the financial-analysis vertical plugin of Anthropic's GitHub repository anthropics/financial-services, defines the plugin's DCF (discounted cash flow) slash command. Its front matter carries the description and the argument hint:

```
---
description: Build a DCF valuation model with comps-informed terminal multiples
argument-hint: "[company name or ticker]"
---
```

The argument is a company name or a ticker symbol. When the user supplies neither, the command instructs Claude to ask, "What company would you like to value?"